Who in a company is able to change a payee's bank details, book transactions or manage the team? Who may start a payment, send it or approve it? One finance skill checks these permissions, and it also takes each proposer through the rules for approving payments, one band at a time. That skill is orla-recipe-approval-matrix, part of Orla Finance Ai Recipes, a plugin listed on the Claude marketplace.